**Changing an agent's mode without disturbing the cached prefix**

Switching a Claude API agent into or out of an orchestration mode, where it fans work out to subagents by default, can be done while earlier cached content stays unchanged. Add the new user turn, and put the mode notice directly after it. Everything before the notice remains byte-for-byte the same, and the position is the one the placement rule requires: after a user turn. Anthropic's Python SDK example on `claude-opus-5-6` works this way. The notice is a mid-conversation system message, so it needs a model and platform that support that feature. Here `MODE_ENTER` holds the mode's full text:

```python
messages.append({"role": "user", "content": user_input})
messages.append({"role": "system", "content": MODE_ENTER})
```